The CB Insights plugin, according to its listing in the Claude marketplace, lets Claude act as a private markets research agent. The listing names four jobs for that role: sourcing companies, building market maps, drafting investment memos and monitoring competitors. All four are described there as powered by CB Insights' predictive intelligence, which is the listing's term for what CB Insights supplies on private companies.